# Troubleshooting: `/web-setup` in Claude Code doesn't behave as expected

`/web-setup` is the Claude Code CLI command that connects GitHub for cloud sessions (Claude Code running on cloud infrastructure) from the terminal, using your GitHub CLI (`gh`) token. A normal run asks for confirmation, prints `Connected as <your-github-username>`, and opens claude.ai/code. These are the reasons a run can go differently.

**The command isn't available on a Team or Enterprise plan.** An Owner has to turn on Quick setup first.

**Your organization has Zero Data Retention enabled.** Neither `/web-setup` nor the other cloud session features can be used. Organizations with customer-managed encryption keys (CMEK) are also unable to start cloud sessions.

**Your organization has the HIPAA configuration applied.** `/web-setup` is not usable. Cloud sessions themselves can be turned on by an Owner once the unified HIPAA configuration is applied, so ask an Owner whether it is applied and whether cloud sessions are on.

**The browser onboarding flow opened.** Claude Code does this when the GitHub CLI isn't installed or isn't authenticated. To use the terminal route, the GitHub CLI has to be installed and signed in with `gh auth login`.

**No confirmation prompt appeared, and a page for connecting GitHub opened.** On Claude Code v2.1.349 or later, this happens when the saved `gh` token renews every few hours. Connect GitHub on that page.

**A warning says that your connection will be replaced.** You already connected GitHub in the browser. Continuing swaps that connection for the `gh` token in your cloud sessions.